**Finding Claude's answer when thinking comes first**

A reply from `claude-opus-5-5` through the Messages API can begin with a thinking block, so the position of the answer in the reply is not fixed. Python code that needs the answer text, such as a SQL query to run, should look it up by block type instead of by index. In "How to make SQL queries with Claude" from the Claude Cookbook, a generator with `next()` does this in place of `content[0]`:

```python
sql = next(block.text for block in response.content if block.type == "text").strip()
```